The cleanup tool at a language-learning startup keeps getting turned away when it tries to delete Claude's data for a retired course channel in Slack. Claude is still switched on in that channel.

The refusal is a safeguard. To protect channels in use, the Claude Tag API (beta, Claude Enterprise organizations only) usually refuses a removal while Claude is on. The tool needs an earlier step: find the channel's ID, which starts with `slch_`, and change the channel's settings so that `enabled` is `false`. In C# and Go, the field is spelled `Enabled`. The removal request, which can't be undone, comes after that.

One exception changes the sequence. Under a restricted compliance configuration, such as zero data retention, the setting can't be changed. There, the tool only finds the ID, and removal works even while Claude is on.